"It only shows names and statuses, right?" asks the owner of a crossword-puzzle generator, about to give a visiting designer look-but-don't-touch access. The workspace, on Claude Models on Google Cloud (Anthropic managed), holds next month's word lists and finished clues.

The read-only role, `roles/claude.viewer`, reaches further than labels. It holds every `get` and `list` permission on workspace resources, and three of those Google Cloud IAM permissions authorize the content itself:

| Permission | Content route it authorizes |
| --- | --- |
| `files.get` | `GET /v1/files/{file_id}/content` |
| `messageBatches.get` | `GET /v1/messages/batches/{message_batch_id}/results` |
| `skills.get` | `GET /v1/skills/{skill_id}/versions/{version}/content` |

With this role the designer could download uploaded word lists, the clues a message batch produced, and the content of any skill version. Metadata and content share the same permission in each case. The owner should grant Viewer only if the designer may see all of that data.